**Q: My loop over the Compliance API's user_preferences list stops whenever a page has fewer rows than I asked for. That's the normal sign of the last page, right? Some members seem to be missing.**

Not for this endpoint, and that stopping rule likely explains the missing members. On `GET /v1/compliance/organizations/{org_uuid}/user_preferences` (Claude Compliance API, beta, Enterprise organizations only), the server bounds how much work it does for each request. A page can therefore contain fewer rows than `limit`, or zero rows, and still be followed by more pages. Ignore the row count when deciding whether to stop. Read `next_page` from each response, send it as the `page` parameter of the next request, and end the loop only when `next_page` is `null`.